**Is there one "stop" command for the self-hosted Claude Managed Agents Docker Compose stack, or two? I've seen it written with and without `-v`.**

There are two, and they do different jobs. This one only shuts the stack down:

```bash
docker compose down --remove-orphans
```

It deletes the containers and leaves both the database and the volumes that hold your sessions' files in place. The second form is destructive, because `-v` deletes the database as well:

```bash
docker compose down --remove-orphans -v
```

Use that form when you intend to erase your agents and sessions permanently. The session volumes need a separate `docker volume rm` step afterward. If you chose your own Compose project name, export it as `COMPOSE_PROJECT_NAME` before you run the `-v` form. Without it, the command can delete data that belongs to another stack.